Two Claude Platform workspaces were given similar colors and are easy to confuse, or one has a typo in its name. Either problem is fixed in the Claude Console by selecting the workspace, opening the three-dot **More actions** menu, choosing **Edit details**, and saving the new color or name. One workspace is treated differently: renaming, archiving and deleting are all ruled out for the organization's default workspace.